**Q: Shortest possible checklist for getting a Zoom Video SDK app to build on Windows?**

The partner-built Zoom plugin's build errors guide for the Zoom Video SDK for Windows (anthropics/knowledge-work-plugins) condenses its advice into four steps. First, order the includes: `<windows.h>` comes first, `<cstdint>` second, and the SDK headers after them.

```cpp
#include <windows.h>
#include <cstdint>
#include "zoom_video_sdk_api.h"
```

Second, link `sdk.lib`. Third, copy the SDK's DLLs to the output directory. Fourth, implement all 80+ delegate methods, which are the callbacks in `IZoomVideoSDKDelegate`. Methods that you don't use still need empty implementations, because a class with unimplemented pure virtual methods fails with `error C2259`, "cannot instantiate abstract class".